Halfway through translating a video game's dialogue, a localization agent needs a new rule: the studio has renamed a main character. The agent runs on Managed Agents with Claude Opus 5.5, and the developer's first idea is to edit the agent's standing instructions while the session continues.

That route is closed, because the agent's own `system` field cannot change during a session. Managed Agents instead accepts a mid-conversation system instruction as a `system.message` event. The developer sends that event with the renaming rule. It applies to that turn and to all later turns, so it does not need repeating for each batch of dialogue.

The mechanism differs from the Messages API, where the same feature means appending a `role: "system"` message to `messages`. For Managed Agents it is available on the Claude API, Claude Models on Google Cloud (Anthropic managed), and Claude Platform on AWS, on select models.